**`_meta.ui.domain` left unset**

`_meta.ui.domain` is a field on an MCP App's resource, and setting or omitting it determines how far the widget iframe's origin extends. This matters for the browser's `BroadcastChannel`, which only connects contexts of the same origin. By default the field is absent, and Claude then derives the origin from the conversation and the connector. A broadcast from a widget in that configuration stays within a single conversation.